Amazon Bedrock (bedrock-runtime) provides interleaved thinking, Claude's ability to think again after a tool returns, in the Messages API. These models have available status:

- Claude Fable 5.2, Fable 5.1 and Fable 5
- Claude Mythos 5.2 and Mythos 5.1
- Claude Opus 5.6, 5.5, 5, 4.8, 4.7 and 4.6
- Claude Sonnet 5.6, 5.5, 5 and 4.6
- Claude Haiku 5.5

Beta status covers Claude Opus 4.5 and Claude Haiku 4.5, both of which interleave only with the deprecated extended thinking.